**Q: Does the order of Claude Code group configurations matter?**

It does, for anyone who belongs to more than one group. Such a member receives only the highest-ranked configuration among their groups, and nothing from the lower ones is merged in. Put your most restrictive or most specific groups at the top.

You set the ranking by dragging the configurations into order under **Organization settings > Claude Code > Managed settings** on claude.ai. If a restrictive contractors configuration sits above a general engineering one, a person in both groups gets the contractors settings. Group configurations are part of server-managed settings on Enterprise plans and aren't available yet when HIPAA is enabled.